# How to Draft a Job Post with the Job Post Structure Guide

The job-post-builder skill, part of Anthropic's Small Business plugin in the anthropics/knowledge-work-plugins repository, directs Claude to follow its Job Post Structure Guide on every posting. The aim is to draw in strong, self-aware candidates, as opposed to producing something that merely checks an HR box. These steps cover the outline and three of its parts.

**Step 1: Lay out the headings in sequence.** They are Opening Hook, About the Company, About the Role, What You'll Do, What We're Looking For, Compensation + Benefits, and How to Apply. Of these seven, the compensation heading is included only when compensation has been provided.

**Step 2: Write the hook around the why.** In two or three sentences, explain why the role exists, which problem it solves, or what moment the company is in. According to the guide, this is what makes a candidate stop scrolling. An opener like "We are looking for an experienced marketing manager" is its example of what not to write.

**Step 3: Picture the hire a year later.** About the Role is a single paragraph on what success looks like 12 months in. It answers the question of what this person will have built, shipped or changed, and it grounds the responsibilities listed next.

**Step 4: Turn the work into bullets.** What You'll Do takes 4–7 bulleted items, chosen because they matter most. Use action verbs, and open each bullet with what the person will own instead of what they will help with. An exhaustive laundry list of duties is to be avoided.